**More effort for one hard step, cache intact**

A long research session may reach a step that deserves a different effort level. Changing the top-level setting would invalidate the Claude API messages cache, so the change is appended to the conversation as a content-less system message instead:

```
{"role": "system", "content": [], "output_config": {"effort": ...}}
```

The request needs the `mid-conversation-output-config-2026-07-01` beta header. Eligible models are Claude Opus 5, 5.5 and 5.6, Fable 5.1 and 5.2, Mythos 5.1 and 5.2, Sonnet 5.5 and 5.6, and Haiku 5.5 (thinking on only).